Messages sometimes arrive twice on the job queue at a home-cleaning marketplace, so "connect this Claude setup to the channel" or "disconnect it" can run again. The developer wants to know which duplicates are harmless.

The setup is a Claude Tag Bundle, and the connection is a Bundle target, the record of one Bundle attached to one Slack channel or workspace. A repeated attach returns `200` with the existing Bundle target, so nothing is duplicated. A repeated detach returns `404`, so the worker needs to expect that status when a disconnect message is redelivered.

Stored IDs survive a disconnect. The same Bundle and channel or workspace always have the same target ID, even after a detach followed by a new attach. The Claude Tag API is a beta that only Claude Enterprise organizations can use.